Student editors at a college newspaper get headline suggestions from Claude. The webmaster tracks consumption by dividing character counts by four, and numbers each call with a counter of his own.

The Claude Messages API already returns token counts and an identifier with the reply. A sample response:

```json
{
  "id": "msg_01XFDUDYJgAACzvnptvVoYEL",
  "type": "message",
  "role": "assistant",
  "content": [{"type": "text", "text": "Hello!"}],
  "model": "claude-opus-5-6",
  "stop_reason": "end_turn",
  "stop_sequence": null,
  "usage": {"input_tokens": 12, "output_tokens": 6}
}
```

The `usage` object reports `input_tokens` and `output_tokens`, which replace his estimate. The `id` value can take the place of his counter, and `model` names the model, here `claude-opus-5-6`. Two fields concern how the reply ended: `stop_reason`, which is `"end_turn"` in this sample, and `stop_sequence`, which is `null`. The remaining fields are `type` with the value `"message"`, `role` with the value `"assistant"`, and `content`, the array of reply blocks.